**The Zoho Desk plugin for Claude and its ticket tools**

Zoho Desk is one of the plugins listed in the Claude marketplace, where it carries the description "Zoho Desk MCP for Customer Support Automation". According to its listing, the plugin automates Zoho Desk customer support workflows, and it does so through MCP tools, the individually named operations that the plugin makes available to Claude. The listing names three things that these tools manage: tickets, contacts and knowledge base articles.

Tickets account for most of the tool names. Five tools cover the basic life of a support ticket. A ticket comes into being through createTicket and is changed through updateTicket. Reading is split between two tools whose names differ by one letter, the plural getTickets and the singular getTicket. Removal is handled by deleteTicket. Taken together, the five give the plugin the ability to create, read, update and delete tickets.

A second group of four tools extends ticket work beyond those basic operations:

- getTicketsByContact, whose name ties tickets to a contact
- getTicketsMetrics, whose name refers to metrics on tickets
- markTicketAsRead, whose name describes marking a ticket as read
- getTicketHistory, whose name refers to the history of a ticket

Spelling matters when telling these apart. The plural form "Tickets" appears in getTicketsByContact and getTicketsMetrics, while markTicketAsRead and getTicketHistory use the singular "Ticket". The marketplace listing gives each tool by name only, so the names are the guide to what each one is for.